A wargame publisher's rules helper caches a thick rulebook in its prompt to `claude-sonnet-5-5`. When a refused question moves to a backup model, the developer expects a fresh cache write. Some responses show cache reads instead, and she is tempted to count on that in every forecast.

What she sees is fallback credit. With server-side fallback, which retries a refused request on another model, the API applies the credit for her. It appears on the fallback attempt's entry in `usage.iterations` as cache reads in place of cache writes, so she compares `cache_read_input_tokens` with `cache_creation_input_tokens` there.

Her forecast cannot assume it. The credit can be zero, and a turn served by sticky routing, which skips the first model on later turns, gets none. Server-side fallback is in beta on the Claude API and Claude Models on Google Cloud (Anthropic managed), using the header `server-side-fallback-2026-07-01`.